Samuel administers Claude for a 60-person architecture firm. Staff keep asking which add-on packages they should use, he emails setup instructions to every new hire, and the firm has built its own bundle of drawing-review instructions that he passes around informally.

These bundles are plugins: installable packages that can hold skills, MCP connectors, commands, and agents. On a Claude Team or Enterprise plan, an Owner can manage plugins for the organization in three ways:

- Choose which plugins members can add.
- Install some plugins for everyone.
- Add the organization's own plugins.

The three controls line up with Samuel's three chores. He can settle which plugins are on offer, install the standard ones for all members, and add the firm's own. This applies if he holds the Owner role and the firm is on a Team or Enterprise plan.